**Which era is used when both MCP peers support old and new revisions**

Two Model Context Protocol (MCP) peers may each be able to use the `initialize` handshake of `2025-11-25` and earlier and the per-request `_meta` of `2026-07-28` and later. Provided they share a modern version, the client remains on the modern scheme. It learns this over HTTP from an opening modern request that succeeds or yields a modern error, and over stdio from a `server/discover` probe answered by `DiscoverResult` or `UnsupportedProtocolVersionError`. This working combination is a dual-era client with a dual-era server.